**`EnvironmentWorker` memory teardown at session end**

`EnvironmentWorker` is the Python, TypeScript or Go SDK worker that runs tools for self-hosted Claude Managed Agents sessions and keeps working copies of attached memory stores under `/mnt/memory/`. When a session ends, it takes three steps with those copies. It runs a final sync, it flushes pending uploads for up to 30 seconds, and it removes the store directories.